**`$`, `e` and `next`: the arguments of a Claude Code mod hook**

`$`, `e` and `next` are the three arguments Claude Code (v2.1.287 or later) passes to every hook, the event handler a mod registers with `on`. `$` is the mods API, which holds every method a mod can call to reach outside itself, grouped in namespaces such as `$.ui` and `$.command`. `e` is the event's input as plain data, for instance a tool call's name and arguments. `next` is the next handler.

```javascript
on('tool.call', async ($, e, next) => {
  $.ui.invalidate('ui.render')
  return next(e)
})
```